`GET /api/v2/pages/{id}/versions` returns the version history of a Confluence page, and `sort=-modified-date` orders it newest first. Adding a version number to the path returns one historical version, including its body. According to the confluence-api skill in Anthropic's claude-tag-plugins repository, blog posts, footer comments and attachments each have a `/versions` endpoint of their own.

```
GET /api/v2/pages/{id}/versions?sort=-modified-date
GET /api/v2/pages/{id}/versions/{versionNumber}
GET /api/v2/blogposts/{id}/versions
GET /api/v2/footer-comments/{id}/versions
GET /api/v2/attachments/{id}/versions
```